**`platform_memory_*` and `platform_memory_store_*` activity types**

In Anthropic's Compliance API activity feed (`GET /v1/compliance/activities`), `platform_memory_created` and `platform_memory_deleted` record the creation and deletion of an agent memory document. `platform_memory_updated` means that a document's content or path was updated. The types with `store` in the name concern agent memory stores: `platform_memory_store_created`, `platform_memory_store_archived` and `platform_memory_store_deleted` record creation, archiving and deletion, and `platform_memory_store_updated` means that a store's name, description or metadata was updated.